**We upgrade our MCP SDK only occasionally. Could a protocol feature vanish on us without a deprecation notice ever showing up?**

Yes, under one condition that SEP-2596 described. That SEP is the Model Context Protocol's feature lifecycle and deprecation policy, created 2026-04-17, with three feature states: Active, Deprecated and Removed. It warned about Tier 1 SDKs that support only the latest specification revision. With such an SDK, a consumer who updates between releases can jump straight from a version that predates the deprecation to one that postdates the removal. The feature is Active before the upgrade and gone after it, and the Deprecated marker never appears. SEP-2596 listed this gap as an open question, so reading the specification changelog remains a way to learn about deprecations.